An hour before a quarterly review, an advisor asks for a briefing that covers a market topic, and the lookup of published research does not go through. He wants to know whether there will be another attempt.

The `/pre-meeting` skill of the Claude for Financial Advisors plugin allows one retry. The research platform is read by the `claude-for-financial-advisors:research-read` subagent. If that dispatch errors, is refused at the concurrent-subagent limit, hasn't come back, or returns `CANNOT CALL`, Claude is told to dispatch it once more, correcting the tool names where they were the fault. After a second failure, Claude leaves the research block out of the prep doc and says why in chat.

This is an exception to the skill's practice of finishing a failed read inline: Claude never reads the research platform itself. The advisor gets either the subagent's entries or an explanation in chat.